A long-term substitute copies a standard code off an old worksheet, and the lookup comes back empty. He worries the standard has vanished.

Anthropic's `k12-lesson-differentiation` skill, which adapts lessons into tiers, reads an empty result differently. When a code search with the Learning Commons Knowledge Graph tool `find_standard_statement` returns nothing, the skill says the code's format probably doesn't match the graph's. Claude is told to fall back to a keyword search on the topic:

```
find_standard_statement(keywords=["<word or phrase>", "<word or phrase>", …], academicSubject="<subject>")
```

The standards returned by that search carry real `code` values, and those values reveal the format the graph actually uses. Claude can then retry the code search, `find_standard_statement(code=<code>, academicSubject="<subject>")`, with the code written in that format.